Part 6 of the cold-start-interview skill, "Outputs and policy document location," takes about 1 minute of the setup interview for the ai-governance-legal plugin in Anthropic's claude-for-legal repository. Claude asks where completed AIAs (AI impact assessments), triage results and vendor AI reviews are saved. It asks where the actual AI or acceptable use policy document is, so that it can read it and suggest edits when drift is found. It also asks whether output files follow a naming convention or are named ad hoc, giving this example:

```
AIA_UseCase_YYYY-MM-DD
```